Two policy requirements can get in the way of moving a workspace off your own bucket: that storage be customer-owned, or that Anthropic Human Review be off. If either one applies, update the organization's policy before detaching the workspace in the Enterprise Frontier Safeguards (EFS) beta. An admin in the Claude Console who finds the **Anthropic managed** card unselectable fixes it by first editing the policy for new workspaces. A script that skips the policy change and calls the Admin API can get back `workspace_policy_violation`.